On the architecture diagram for a chess-coaching agent, a developer labels each session "discarded after the run," reasoning that the agent's tools and saved opening notes sit on the club's own server.

That label is inaccurate. Sessions in Claude Managed Agents (beta) are stateful resources, and their transcripts persist until you delete them. Getting rid of a transcript is a step that the developer takes.

The diagram's retention note needs care too. Memory stores in self-hosted sandboxes, where your own worker downloads and syncs the notes, are not eligible for zero data retention (ZDR). The one exception is self-hosted Managed Agents under Legacy ZDR. Outside that arrangement, running the sandbox yourself doesn't make the feature ZDR eligible. This status applies to `/v1/agents`, `/v1/sessions` and `/v1/environments`.